Three faults in a signature produce three different codes in the Zoom Meeting SDK for Web, according to the error-code reference in the Zoom plugin for Claude. An expired JWT needs a fresh signature with a valid `exp` and shows up as `3705` SIGNATURE_EXPIRED. A wrong role, where 0 is participant and 1 is host, gives `3708` ROLE_ERROR. Failed verification points to the SDK secret or the signature generation and returns `3712` SIGNATURE_INVALID, which a Client View error handler can catch:

```javascript
switch (err.errorCode) {
  case 3712:
    console.error('Signature invalid - check SDK secret');
    break;
}
```